**Which claims should my federation rule check for an AKS workload?**

*New to this. My pod gets a v2.0 Entra token through Entra Workload Identity, and the Anthropic rule for the Claude API needs claims and an audience. What goes where?*

A federation rule decides which tokens can be exchanged for an Anthropic access token. Match two claims: `oid`, the object ID of the managed identity, and `tid`, your Entra tenant ID. With v2.0 tokens, `match.audience` is the client ID of the app registration that represents the Claude API audience, the `<APP_ID>` GUID. Decode a real token and copy its `aud` value exactly. Make sure that you decode the Entra-issued token from the `client_credentials` exchange, because the rule sees that token and not the Kubernetes-projected file.